Because Claude Code can run terminal commands by itself, the permissions behind those commands matter. Claude gains every ability of the account a command line tool (CLI) is logged in with; an admin login on a room booking tool would let Claude cancel anyone's booking. Restrict this by making the CLI's saved sign-in an account that can perform only the actions Claude requires.